A backfill job that pulls months of user activity while a dashboard polls cost reports draws on one shared allowance, even if each program authenticates with its own key. Together they get 60 requests per minute by default, whichever endpoints they call. The reason is that the Claude Enterprise Analytics API applies its rate limit to the organization as a whole. Extra keys add nothing to it, and a change to the limit is discussed with the Anthropic account team.